**Can I paste any vendor's OAuth client secret into the Client secret field for a Claude Desktop managed MCP server?**

Not in the Enterprise Admin Console. It stores a value in **Client secret** only for a Google OAuth client of the **Desktop app** type, and three conditions must hold:

* The value begins with `GOCSPX-`.
* **Authorization server** is exactly `["https://accounts.google.com"]`.
* **Tenant ID** is empty.

Other identity providers' secrets stay on the device, supplied by a script whose path goes in **Client secret helper script**. Before doing either, confirm that you need a secret: add one only when the identity provider refuses sign-in without it.